`diagnostics` is a field that the `Extra inputs are not permitted` error could name in Claude Code versions before v2.1.302, even with no gateway involved. It appeared when a session that had already used the Anthropic API moved to Amazon Bedrock or Google Cloud's Agent Platform without a restart. A session left open moves to Bedrock, for example, when you run `/setup-bedrock` in another Claude Code window. On those versions, run `/clear` in the affected session or restart it.